Some applications resend the same content to the Claude API with gaps longer than 5 minutes, which is more than the default time that cached content lives. For them, the stored preprocessing can be kept longer in exchange for a higher cache-write price, meaning a higher charge for storing content in the cache. That choice is the optional 1-hour lifetime of prompt caching, which replaces the 5-minute default only when the developer opts for it.